**Q: I'm new to editing PowerPoint files at the XML level. I have a solid line on a slide and want it dashed. What do I add, and should I just write the whole line in XML?**

The PowerPoint XML reference in the pitch-deck skill of the Pitch Agent plugin (anthropics/financial-services repository) makes a line dashed with one element. On a shape with `<a:prstGeom prst="line">`, put `<a:prstDash val="dash"/>` inside the `<a:ln>` element, after its `<a:solidFill>`:

```xml
<a:prstGeom prst="line">
  <a:avLst/>
</a:prstGeom>
<a:ln w="12700">
  <a:solidFill>
    <a:srgbClr val="E67E22"/>
  </a:solidFill>
  <a:prstDash val="dash"/>
</a:ln>
```

Don't write the whole shape by hand. The reference intends these patterns for targeted modifications of existing elements and says initial shape creation belongs to python-pptx, since direct XML risks shape ID collisions. Work on a backup copy, and replace the placeholder color `E67E22` with your brand color.